**`content` came back as an empty list, although text was streamed**

This can happen when the final response of a multi-request turn is cut off partway through a block. Unfinished blocks are left out of `content`, and if the response completed none, nothing remains there. The text isn't lost: it can be read from the stream events of that block or from the `incomplete_content` field.

```json
{
  "content": [],
  "incomplete_content": [{ "type": "incomplete_text", "text": "A B-tree ind", "citations": null }],
  "stop_reason": "max_tokens"
}
```

Displaying it is allowed unless the response stopped with `refusal`. The behavior belongs to Resumable Messages, a Claude API beta (`resumption-2026-10-08`).